The cold-start-interview skill belongs to the regulatory-legal plugin, also called the Regulatory Counsel Plugin, in the anthropics/claude-for-legal GitHub repository. Its scripted opening has Claude tell the user that it will watch their regulators and report when something moves. The script then adds that "something moves" happens daily, and ends: "I need to know what actually matters to you so I'm not crying wolf." The setup questions begin after this opening.